**Authenticating Claude apps gateway to Agent Platform with the runtime service account**

To have Claude apps gateway call Google Cloud's Agent Platform as the service account it runs under, through Application Default Credentials (ADC), leave the upstream's auth mapping empty. The upstream uses `provider: vertex`, your project ID, and either `global` or a region that offers your models. The snippet comes from the Google Cloud example (illustrative, not supported for production) for Cloud Run with an internal load balancer in front.

```yaml
listen:
  host: 0.0.0.0
  port: 8080
  public_url: https://claude-gateway.internal.example.com
  trusted_proxies: [169.254.0.0/16, <your-proxy-only-subnet-cidr>, <your-load-balancer-ip>]
upstreams:
  - provider: vertex
    region: <your-region>
    project_id: <your-project>
    auth: {}
```

The setting that does this in `gateway.yaml` is `auth: {}`.